Before wiring up a live service, a QA tester needs realistic test data for the message that arrives when a Zoom call begins, and she is unsure where the call's title sits in it.

The meeting-lifecycle example in the partner-built Zoom plugin (anthropics/knowledge-work-plugins) gives a sample `meeting.started` webhook payload:

```json
{
  "event": "meeting.started",
  "event_ts": 1707486720000,
  "payload": {
    "account_id": "abc123",
    "object": {
      "id": "93123456789",
      "uuid": "xyzAbC1234==",
      "host_id": "def456",
      "topic": "Q1 Planning Meeting",
      "type": 2,
      "start_time": "2025-03-15T14:00:00Z",
      "duration": 60,
      "timezone": "America/New_York"
    }
  }
}
```

The top level has three fields: `event`, `event_ts` and `payload`. Inside `payload` are `account_id` and an `object` describing the meeting with `id`, `uuid`, `host_id`, `topic`, `type`, `start_time`, `duration` and `timezone`. The title is therefore at `payload.object.topic`. In this sample the meeting `id` is a quoted string.